**Do Console editing and redaction still work after self-hosting?**

Yes: viewing and editing memories in the Console, redacting them and using memory versions all function the same whether a Claude Managed Agents session runs in the cloud or on a self-hosted environment. Observing the agent is just as direct, since its memory reads and writes show up as normal tool events in the event stream. Self-hosting moves tool execution into the developer's sandbox, where the memory files are only a synced copy. Authority stays with the memory store kept by Anthropic.